After his laptop wakes up, Renzo wants his MCP-connected agent to catch up on chat messages, but not on everything. His first instinct is to ask for "just the last twenty", and he cannot find a parameter for it.

None exists in the MCP Events extension as defined in SEP-3415 (created 2026-10-05). Replay, meaning the delivery of missed events when a client resumes, is bounded only by a time floor, `maxAgeMs`. Renzo should limit his catch-up by age with `maxAgeMs` and not by count.

Time was chosen because a time-anchored start is the universal primitive across replayable systems: Kinesis has `AT_TIMESTAMP`, JetStream has `by_start_time`, and Kafka has `offsetsForTimes`. Asking for "the newest N" needs a backward seek that many upstreams cannot do cheaply, and it is ambiguous about which end it counts from. Replay itself is optional per event type.